AWS Core, a plugin in the Claude plugin marketplace for building, deploying, and operating applications on AWS, comes with skills for using core AWS services. The listing names these services: Lambda, API Gateway, Step Functions, ECS/Fargate, ECR, IAM, Amazon Bedrock with Knowledge Bases and Guardrails, and AWS Blocks. Bedrock is listed together with its Knowledge Bases and Guardrails.